**Refresh** is a button on an account opened from the **Linked accounts** page of Anthropic's Verification Portal. Use it if you set up Claude Platform on AWS or Claude Models on Google Cloud (Anthropic managed) after linking the account. It verifies the account again and links the account's new Claude Platform organization to yours. You can't undo that link yourself, so first check for reasons to wait. Only an AWS account or Google Cloud project linked with the "Link a cloud account" steps has the button.